**A refusal arrives in the middle of a chat**

Several turns into a chat built on the Claude API, one request gets refused. The application's code spots the refusal, sends that request to a second model, and continues the conversation with the second model from then on. All three moves belong to one pattern, so the switch extends past the single refused request. Claude Platform publishes this pattern as the example "Retrying a refused request on another model."